**Design note: version floor for a token and thinking monitor in Ruby**

*Goal.* We are building a panel for a Ruby service that tracks token use and thinking during Claude API calls. This note fixes the version of the Anthropic Ruby SDK that the panel requires.

*Inputs considered.*

- Token budgets entered the SDK in 1.35.0 (2026-04-16), in the same release as `user_profiles`. This is the oldest dependency.
- The thinking-token-count beta, added in 1.43.0 (2026-05-21), provides estimated tokens in thinking block deltas when streaming. The panel will label these figures as estimates.
- The stop reason `model_context_window_exceeded` was added in 1.58.0 (2026-07-23). The panel will list it as its own category.
- The `updates` thinking display mode, a beta feature, was added in 1.66.0 (2026-08-26).

*Options.* Requiring 1.58.0 covers token budgets, streamed thinking estimates and the new stop reason, with one beta dependency. Requiring 1.66.0 adds the `updates` mode and a second beta dependency. Version 1.66.0 also introduced support for Organization API endpoints and added discriminator enums to discriminated union modules, the modules for types that have several variants.

*Decision.* The first iteration requires 1.58.0. The `updates` display mode goes into a second iteration, which will raise the requirement to 1.66.0.